After `helm upgrade` delivers new settings to self-hosted Claude Managed Agents on Kubernetes, two steps remain. The servers must be restarted:

```bash
kubectl -n cma-server rollout restart deployment -l anthropic.com/role=server
```

Then the result must be verified, and any failure repaired without delay. If the replacement servers are unable to start, the earlier ones lose the old settings at their next restart. The verification uses a five-minute timeout and the `rollout status` subcommand:

```bash
kubectl -n cma-server rollout status deployment -l anthropic.com/role=server --timeout=5m
```